The `/v1/organizations/federation_rules/{rule_id}/workspaces` subresource of the Claude Admin API controls the workspaces in which a Workload Identity Federation (WIF) federation rule can mint tokens. It takes `GET` and `POST`, while `DELETE` targets a path ending in the workspace ID. After a rule exists, further workspaces are added here. The list comes back complete, with no pagination.

```
GET    /v1/organizations/federation_rules/{rule_id}/workspaces
POST   /v1/organizations/federation_rules/{rule_id}/workspaces
DELETE /v1/organizations/federation_rules/{rule_id}/workspaces/{workspace_id}
```